The head of a biomarker discovery team is deciding which tools to recommend, and a colleague has asked whether the pathology slide analysis available in Claude is aimed at groups like theirs. It is. The Owkin integration with Claude, which gives access to Owkin's Pathology Explorer agent for H&E slides from TCGA, is intended for pharma researchers and healthcare providers, and it carries the condition Research Use Only. Drug development and biomarker discovery teams are among the named example audiences. The others are translational and immuno-oncology researchers, novel drug discovery teams, digital pathology research groups, and companion diagnostic development groups. In her recommendation, the team lead can list the Owkin connector as a fit for the team's research work and should state the Research Use Only limit alongside it.